**Recipe: adding a second tool to an existing beta Messages loop (Anthropic Java SDK)**

Suppose an application already offers Claude a `GetWeather` tool class that returns `Weather` objects, and now needs a book lookup.

**1. Write the class.** Parameters are public fields, and the work goes in a method. Both annotations come from `com.fasterxml.jackson.annotation`. Keep the class top-level or `static` nested.

```java
@JsonClassDescription("Find a book title by ISBN")
static class LookupISBN {
    @JsonPropertyDescription("The ISBN of the book")
    public String isbn;

    public Book execute() { return new Book("Example title"); }
}

static class Book {
    public String title;
    public Book(String title) { this.title = title; }
}
```

Register it with `.addTool(LookupISBN.class)` on the beta `MessageCreateParams` builder.

**2. Work out the name.** A capital after a lowercase letter gains an underscore, as in `ParseJSON` to `parse_json`, which gives `lookup_isbn`. A capital between an uppercase and a lowercase letter gains one too, as in `MyJSONParser` to `my_json_parser`.

**3. Extend the dispatcher.** `input(Class<T>)` converts the call's JSON parameters into an instance. Each branch guards against `null`, and unexpected names still throw.

```java
private static Object callTool(BetaToolUseBlock toolUseBlock) {
    if ("get_weather".equals(toolUseBlock.name())) {
        GetWeather tool = toolUseBlock.input(GetWeather.class);
        return tool != null ? tool.execute() : new Weather("unknown");
    }
    if ("lookup_isbn".equals(toolUseBlock.name())) {
        LookupISBN tool = toolUseBlock.input(LookupISBN.class);
        return tool != null ? tool.execute() : new Book("unknown");
    }
    throw new IllegalArgumentException("Unknown tool: " + toolUseBlock.name());
}
```

**4. Leave result handling alone.** `contentAsJson` accepts an `Object`, so `Book` and `Weather` take the same path:

```java
BetaContentBlockParam.ofToolResult(BetaToolResultBlockParam.builder()
    .toolUseId(toolUseBlock.id())
    .contentAsJson(callTool(toolUseBlock))
    .build())
```

Collect one such entry per `tool_use` block into a `List<BetaContentBlockParam>` and pass it to `.addUserMessageOfContentBlockParams(toolResults)`, which sends them together as one user message.